**Strict tool use doesn't support bounds**

Strict tool use, enabled with `strict: true` on a Messages API tool, had no support for bounds as of October 2026. A request whose schema contains `minimum`, `maximum`, `minLength` or `maxLength` returns a 400 error. Bounds are handled in two other places. A validator function in the backend checks them, for example one written with Pydantic's `@field_validator` in Python, and the field's description states them.